The general failed-upload rules of the Claude Platform Plugins API handle any response to a resent Create a plugin request that is neither success nor `409 plugin_name_taken`. For each status, they tell whether the upload was stored and what to do. A `400`, `401`, `403`, or `413` was not stored, so fix the cause. A `429` was not stored, so wait for the time in `retry-after` and send again. A `503` with `error_code: "registration_pending"` was stored, so run the registration again. Any other `5xx` might have been stored.